**The `setupUI(role)` example for Zoom webinars**

`setupUI(role)` is an example function in the Meeting SDK webinars reference of the partner-built Zoom plugin (anthropics/knowledge-work-plugins) that adjusts an embedded webinar's UI by role. For an `attendee`, it hides the video controls because attendees can't send video, shows the Q&A panel and raise-hand button, and disables the unmute button until the attendee is promoted. A `panelist` or `host` gets full controls.

```javascript
function setupUI(role) {
  if (role === 'attendee') {
    hideElement('#videoControls');
    showElement('#qaPanel');
    showElement('#raiseHandButton');
    disableElement('#unmuteButton');
  } else if (role === 'panelist' || role === 'host') {
    showAllControls();
  }
}
```